**Q: I'm new to Etsy and trying to decide whether a product idea is worth pursuing. Does the Keyword Research for Etsy plugin help with that, and do I need a saved report first?**

It helps, and a saved report is only one of two routes. The `niche-report` skill in the Keyword Research for Etsy plugin, from the Claude marketplace, studies a product niche on Etsy. It covers demand, competition, the leading listings and shops, and listing ideas. The skill works either from a saved MakeBox report or from a quick free look, so it has a way to proceed when you have no report saved. Your question matches its stated purpose: it is meant for when a seller asks if a niche is worth it.